**Google Vertex AI in the Claude Code login prompt**

Google Vertex AI is the label that Claude Code's login prompt still uses for Google Cloud's Agent Platform, formerly Vertex AI. Selecting it opens the login wizard for Claude Models on Google Cloud (Google managed), the service in which Google operates the Claude models. Start Claude Code, select 3rd-party platform at the login prompt, and then pick Google Vertex AI.

```bash
claude
```

Someone who is already signed in reaches the same menu by running `/login`.